**Limiting subagent spawns in a Claude Code session**

To stop runaway delegation loops, Claude Code began limiting the number of subagents that one session could spawn, starting with version 2.1.212 on July 17, 2026. A session's budget was 200 spawns by default. There were two ways to get more room: the `/clear` command reset the budget, and the number itself could be overridden with `CLAUDE_CODE_MAX_SUBAGENTS_PER_SESSION`.